**Where hedged requests help**

Hedged requests, second attempts started at a deadline with the first finisher kept, are expected to help mainly when slow Claude API tasks come from sampling variance or from stalls. Sampling variance is the run-to-run difference in what the model generates. Hedging offers less when tasks are slow simply because they are long, as the second attempt is then long too. Find out why the slow tasks are slow before adopting it.